**The cost estimate vanished from the Usage page**

After an update, a finance partner told the administrator of a third-party (3P) Claude Desktop deployment that the Usage page no longer showed estimated costs. The administrator checked the configuration, and `inferenceModelPricing` and `inferenceModelPricingMultiplier` were both still there.

The cause was a breaking change in Claude Desktop v1.44121.1 (2026-09-02). For 3P deployments, the release made the Usage page cost estimate require `inferenceModelPricingEnabled`. The other two keys no longer turn the estimate on by themselves. They only refine it while `inferenceModelPricingEnabled` is on.

The fix is to turn on `inferenceModelPricingEnabled` in the deployment's configuration. The existing values for `inferenceModelPricing` and `inferenceModelPricingMultiplier` can stay, and they shape the estimate again once it is on.